**One of our admins is covered by a custom role that blocks Claude Mobile apps, but she also manages roles. Could she lift her own block?**

Yes. On Claude Enterprise plans, where a mobile app restriction can be set on a custom role's Restrictions tab, anyone who can manage roles can remove a role's restriction. That includes a restriction that applies to them personally.

The removal leaves a record. These changes appear in your audit logs and in the Compliance API. A role can't loosen the organization-wide Mobile app restriction setting, so if your organization has a block option selected, it still applies to her after the role's restriction is removed.